**What does `BetaFallbackState` actually track?**

*New to refusal fallback. I see it in Python and don't get the point.*

It holds one thing: the position of the fallback entry that took over. In the client-side refusal fallback middleware (beta) of the Claude SDKs, requests that share a state start at that entry instead of the model you requested. If the second entry in your list answered turn 3, turn 4 begins there.

```python
state = BetaFallbackState()  # one per conversation

with state:
    ...  # beta Create a Message calls
```

Create one state for each conversation, or one for any wider scope that should move together. Everything sharing the state moves at once, so a handover in one request changes where the others start.